In her sprint estimate, a Go developer at a payments analytics firm gave half a day to "install the ready-made process that picks up agent jobs on our servers." The firm reaches Claude through its Google Cloud project.

The estimate needs revising. Claude Managed Agents supports self-hosted sandboxes (beta) on Claude Models on Google Cloud (Anthropic managed), but the pre-built self-hosted workers don't support this offering. That holds for the worker in the Go SDK, and equally for those in the Python and TypeScript SDKs and the `ant` CLI, so switching among them won't help.

She needs to implement her own worker that calls the Environments Work endpoints directly. The worker authenticates with Google Cloud credentials, as API keys aren't supported, and needs the roles and permissions described under IAM permissions for environments. Memory stores (beta) also aren't supported in self-hosted sandboxes on this offering.